**Unknown event type hits my Inference hooks endpoint. Return 400?**

Return an allow verdict with HTTP 200:

```json
{"action": "allow"}
```

In Claude Enterprise Inference hooks, the top-level `type` of a frame (the request sent to your AI security server) identifies the event. A new event type can't be handled by skipping a field, because a request is still waiting on a verdict.

A 400 or any other error status counts as a webhook failure, so your organization's failure handling setting decides the outcome. Sustained failures then trip the circuit breaker, at which point Anthropic stops enforcement and failure handling covers every request.